Data that an agent may be unable to find calls for an optional field in its output schema. Git blame is an example: some files may have none, so an agent built with the Claude Agent SDK to list TODO comments cannot always report an author or a date. With structured outputs, where the agent's answer is validated against a JSON Schema, the solution is to declare `author` and `date` under `properties` but keep them out of `required`. The agent then includes them when it has values and drops them otherwise. In Python:

```python
{
    "type": "object",
    "properties": {
        "text": {"type": "string"},
        "file": {"type": "string"},
        "line": {"type": "number"},
        "author": {"type": "string"},
        "date": {"type": "string"},
    },
    "required": ["text", "file", "line"],
}
```